# Glossary: Terms from Anthropic's "Skills explained" Guide

Anthropic published this guide on March 5, 2026. Its comparison table assigns each of five building blocks one thing that it provides, and those assignments appear below alongside the vocabulary of MCP.

**MCP (Model Context Protocol).** This open standard connects AI assistants to the external systems where data lives, including content repositories, business tools, databases and development environments. It forms a universal connection layer between AI applications and existing tools and data sources. What it provides is tool connectivity, and it spares developers from building a custom integration per data source, since they target one protocol.

**MCP client.** A client is the party that connects to MCP servers. Claude is the guide's example.

**MCP server.** A server exposes data and capabilities for clients to connect to.

**Project.** A Project is a self-contained workspace with its own chat histories and knowledge base, and it supplies background knowledge.

**Prompt.** Written in natural language during a conversation, a prompt gives Claude moment-to-moment instructions.

**Skill.** A Skill is a folder of instructions, scripts and resources that Claude discovers and loads when relevant to a task. Its contribution is procedural knowledge.

**Subagent.** This specialized AI assistant has its own context window, custom system prompt and specific tool permissions. Among the five building blocks, it is the one that provides task delegation.